**What JupiterOne is**

JupiterOne is described in its Claude marketplace listing as an agentic risk management platform. According to that listing, the platform maps four kinds of things, namely cloud resources, identities, devices and vulnerabilities, along with the relationships between them. The result is a queryable graph, which the JupiterOne connector for Claude lets users work with in natural language.